An onboarding tool at a staffing agency on Claude Enterprise is meant to do three things: show how actively teams use Claude, show what that use costs, and send invites to new hires. Its developer holds one Analytics API key and wonders how far it reaches.

An Analytics API key is an Enterprise Admin API key, created in claude.ai, that carries the `read:analytics` scope. A scope determines what the key can call. With `read:analytics`, the key works with the Claude Enterprise Analytics API for engagement and adoption data, and also with the Usage and Cost Analytics API for token usage and cost. The first two features are covered.

Sending invites is different. Admin API endpoints, such as those for members and invites, require other scopes on an Enterprise Admin API key, so `read:analytics` alone will not support the third feature.